"Probably has rooftop experience since they worked commercial" is the kind of guess that admits bias, whether it helps or hurts the applicant. The remedy is to record a dash for any criterion the resume is silent on. A related risk is rewarding polish, since a plain description and an elaborate one may cover an identical job, so the score should follow the work. Both instructions to Claude come from the hiring-screener skill in Anthropic's small-business plugin.